Sometimes Claude Fable 5 produces better work with fewer directions. Take a report-writing agent whose skill dictates every step because a prior model needed that guidance. On Claude Fable 5, instructions this prescriptive can pull output quality down. Compare the result with and without the older wording, and if the default is better, consider deleting that wording. Anthropic lists this review among its recommended scaffolding changes for Claude Fable 5, under the name refactoring existing prompts and skills.